November 9, 2027 is the earliest date on which Anthropic may retire Claude Fable 5.2, so a team planning a deployment can treat it as a lower bound on the model's lifetime. Exactly a year before that, on November 9, 2026, the model was released. The status listed for Claude Fable 5.2, whose Claude API ID is `claude-fable-5-2`, is Active (latest).